**When a new marketplace source reuses a name you already have**

Claude Code will not swap out a plugin marketplace you already added just because another source publishes a catalog under the same name. Suppose `acme-tools` came from `github:acme/plugins`, and you then install a plugin while naming some other source with `--marketplace <source>`, in a session or at the shell. If the fetched catalog is also called `acme-tools`, the original marketplace stays and the plugin is left uninstalled. The message for this case begins `Marketplace "acme-tools" is already added from a different source`.